Short on system drive space, a video studio's technician, Anselm, repointed the `LOCALAPPDATA` environment variable to a second disk and installed Git there. He expected Claude Desktop on Windows to follow the variable to the SSH program, but connections to the render server fail.

The studio's policy names a per-user OpenSSH client, with `sshClientPath` set to `%LOCALAPPDATA%\Programs\Git\usr\bin\ssh.exe` (Claude Desktop 4.4212.0 or later, on devices with one user). Claude Desktop looks in `AppData\Local` under the user's profile folder, even if `LOCALAPPDATA` points elsewhere. A junction to the second disk doesn't help either: with every link and junction followed, the path must resolve to a file in `AppData\Local` under the signed-in user's profile folder.

Anselm can reinstall the client there, but Program Files is the better location where packaging allows it, because under `AppData\Local` the user or the user's programs can replace the client.